Hundreds of new ads in minutes, where the job had taken hours, was the output Anthropic reported for a system of two specialized sub-agents. Given CSV files with hundreds of ads, the system spotted those that underperformed and wrote new variations that kept to strict character limits. Anthropic's Growth Marketing team built this agentic workflow, one of the examples in the company's July 24, 2025 article on Claude Code.